**Two teams share our self-hosted Claude Managed Agents server. If I list both teams' mailboxes, how are the risk detection emails divided between them, and who appears as the sender?**

They aren't divided. Each address in `mail.recipients` gets every alert, so both teams receive all of them, and each recipient can see the other addresses. Risk detection sends these emails when a daily check finds new high-risk sessions and when it pauses an agent.

The sender is the address in `mail.from`. Both settings are required, along with `mail.host`, and neither accepts display names:

```yaml
mail:
  host: smtp.example.com
  from: cma-server@example.com
  recipients:
    - team-a@example.com
    - team-b@example.com
```